A ramen-review site routes its summarizer with the `jp` prefix on Amazon Bedrock's `bedrock-runtime` endpoint. The developer wants to compare Claude Opus 4.6, 4.7, 4.8 and 5 without changing that routing.

The prefix begins the inference profile ID and sets where AWS sends the request. Two of the four models are listed with `jp`: Claude Opus 4.8 (`anthropic.claude-opus-4-8`) and Claude Opus 4.7 (`anthropic.claude-opus-4-7`) take `global`, `us`, `eu`, `jp` and `au`. Claude Opus 5 (`anthropic.claude-opus-5`) and Claude Opus 4.6 (`anthropic.claude-opus-4-6-v1`) take `global`, `us`, `eu` and `au`, so comparing them means another prefix. The Opus 4.6 ID ends in `-v1`, as in `global.anthropic.claude-opus-4-6-v1`.

Opus 4.6 also doesn't support API version `2026-10-21` on Bedrock, which the latest Anthropic SDK sends by default, and such requests can return a 400 error. AWS's model cards may show prefixes added later.